The head of procurement at a manufacturing company has approval to try an AI tool in his department, but he has no plan yet. He does not know which step comes first, how to run a small trial, or how to extend the results if the trial goes well.

Those questions match the scope of Anthropic's guide "Deploying Claude across your organization: How Anthropic uses Cowork". The guide walks through how to deploy Claude Cowork across a business function, and it covers three topics: where to start, how to structure a pilot, and best practices for scaling what works. Since procurement is a single business function, he can read the guide in that order, using the first topic to choose a starting point, the second to design his trial, and the third to plan its expansion.